Priya maintains a small web tool that runs Zoom's diagnostic checks for her company's help desk, and a newer release of the library it depends on has come out. She wants to know whether this library has an upgrade procedure of its own or whether she should follow a general one.

The library is the Zoom Probe SDK. The partner-built Zoom plugin in Anthropic's knowledge-work-plugins GitHub repository answers her question in its Probe SDK versioning and compatibility reference. Its upgrade strategy is to use the standard upgrade workflow, which the plugin documents in `general/references/sdk-upgrade-workflow.md` under its `skills` directory. Priya therefore opens that file for the procedure. The Probe SDK reference supplements it with two lists specific to this SDK: known compatibility risks and a safe upgrade checklist.